A museum is captioning its photo collection. The lead agent writes a small program that fans the photos out to many workers, and the developer has a to-do item: "tidy up each worker as it finishes, before we run out of room."

That item can be deleted. In Claude Managed Agents (beta), a program that the primary thread's agent writes and the server runs is a workflow, and each worker in the workflow run has a session thread. The server archives a run's threads on its own. Client code has no need to archive them, and it cannot do so while the run is open. Room is no concern either, because a run's threads are exempt from the limit of 25 child threads per session.

To leave these threads alone in other cleanup code, check `workflow_run_id` in the thread list. It is `null` everywhere except on a run's threads.